**`fast_mode_state` on `SDKResultMessage`**

`fast_mode_state` is an optional field on the TypeScript Agent SDK's result message that reports the status of Claude Code's fast mode. It has three values: `"on"`, `"off"` and `"cooldown"`. The `"cooldown"` value covers the period after a fast mode rate limit. In that period Claude Code gives no reason code in the companion field `fast_mode_disabled_reason`, and it turns fast mode back on itself once the cooldown expires.